**Doesn't the `auto` permission policy mean no approvals? My nightly Claude Managed Agents job runs unattended, so I'd just allow anything that stops.**

Under `auto`, a tool call can still pause for your approval. When nobody is watching the run, answer `deny`, and never answer `allow` to every paused call. The policy is set in the `default_config` of the `agent_toolset_20260401` entry, and the `configs` list holds per-tool settings. This example, for the Anthropic Python SDK's beta API, turns both web tools off:

```python
agent = client.beta.agents.create(
    name="Nightly Agent",
    model="claude-opus-5-6",
    tools=[
        {
            "type": "agent_toolset_20260401",
            "default_config": {"enabled": True, "permission_policy": {"type": "auto"}},
            "configs": [
                {"name": "web_fetch", "enabled": False},
                {"name": "web_search", "enabled": False},
            ],
        },
    ],
)
```

Set `enabled` to `True` on `web_fetch` or `web_search` only when the job needs the web.